Felipe studies architecture, and his course materials are mostly lecture handouts saved as PDFs and photos of sketches. He wants to build a study app with Claude and asks whether those files can go into it.

They can be uploaded. Anthropic's article "Build and share AI-powered apps with Claude" covers Claude-powered artifacts, apps built in the Claude app that interact with Claude through an API. It carries an update dated July 17, 2025 that reads: "Upload PDFs, images, and more into your artifact." The article also lists processing files among the things users can do with these artifacts.

Felipe would enable the interactive capability in the Claude app, describe the study app so that Claude writes the code, and then upload his handouts and photos into the artifact.